An operations director is planning how to package her company's know-how for Claude Cowork, and she is stuck on scope. Her notes list loose ideas, and she cannot tell which of them amounts to a package.

The unit to look for is the workflow. A Cowork plugin is a packaged set of skills, and it can take two shapes: an end-to-end process whose steps run in sequence, or a bundle of a team's most-used skills that don't depend on each other. In either shape, the plugin is a package built around workflows.

"Renewal prep for our customer success team" is a plugin. So is "equity research for our fund", and so is "the monthly board cycle for the CFO's office". She can sort her notes by asking which workflow each idea belongs to.